A regulatory coordinator at a university site has a stack of safety events and must decide which ones the IRB needs to hear about, and how fast. According to Anthropic's clinical trial protocol skill, three kinds of event are reportable to the IRB: serious adverse events (SAEs) that are both unexpected and related to the intervention, deaths, and protocol deviations involving increased risk. The deadline follows the IRB's own requirements, and for unexpected related SAEs it is typically within 5-10 calendar days, so the coordinator confirms the local rule before relying on that range. Reports go through the IRB submission portal or by email. Separately, a summary of all SAEs is included in the annual continuing review.